**Recognizing a retention rejection in request logs**

When logs show 400 responses only for calls to Claude Fable 5, 5.1 or 5.2 or Claude Opus 5.6, the retention configuration is one thing to check. These models need 30-day data retention, or an organization qualified to use them with zero data retention. If the configuration satisfies neither, the Claude API returns this `invalid_request_error`:

```json
{"type": "error", "error": {"type": "invalid_request_error", "message": "In order to access this model, your organization or workspace must have data retention enabled."}}
```

For Claude Mythos 5, 5.1 and 5.2, the same shortfall appears as a 404 `not_found_error` instead.